The JWT bearer request that delivers a Claude Managed Agents workload authorization grant (beta, by request) is a form-encoded `POST` to your token endpoint. Line breaks are added here for readability:

```http
POST /token HTTP/1.1
Host: auth.example.com
Content-Type: application/x-www-form-urlencoded

grant_type=urn%3Aietf%3Aparams%3Aoauth%3Agrant-type%3Ajwt-bearer
&assertion=eyJhbGciOiJFUzI1NiIs...
&resource=https%3A%2F%2Fmcp.example.com%2Fmcp
&scope=tickets%3Aread
```

`assertion` carries the grant, a short-lived JWT that identifies the agent. `resource` repeats the value from your protected resource metadata, and you must confirm that it identifies an MCP server this customer is allowed to use.